**Q: What did Anthropic's article "Build production agents with computer use, the Skills API, and the Files API" announce?**

It announced that three capabilities became generally available on the Claude Platform: computer use, the Skills API, and the Files API. Computer use also gained a new browser use tool, meant for agents that work in web applications.

Anthropic described the combined result as letting developers build agents that operate software, apply a team's expertise, and return finished files. Each piece covers part of that. Computer use and the browser use tool operate the software, the Skills API holds a team's uploaded folders of instructions, scripts, and templates, and the Files API stores the documents an agent reads and writes.